Someone setting up theme variables for a project tracker needs exact hex values and wants to know which color goes where. The Canopy specification in Anthropic's archived riv2025-long-horizon-coding-agent-demo repository, `prompts/canopy/BUILD_PLAN.md`, lists them:

```
Forest Green (primary): #1B4332
Sage (secondary): #52796F
Amber (accent): #D4A373
Deep Teal: #2D6A4F
Page Background: #FAF9F6
Primary Text: #2D3748
Dark theme Page Background: #1A1F2E
```

Forest Green is the main brand color and fills the nav bar. Sage serves secondary buttons and highlights, Amber marks CTAs (calls to action), active states and links, and Deep Teal covers hover states. The page background is a warm off-white rather than pure white, and primary text is a rich charcoal rather than pure black. In the dark theme, accent colors stay similar but are slightly adjusted for contrast.